The closing summary of Step 4 in Anthropic's clinical-trial-protocol skill (anthropics/life-sciences repository) is a concise report that Claude is told to display. It gives the intervention name, protocol version and date, Step 4 completion status, the sections generated, the operations file with its size, the sample size results, a DRAFT disclaimer and next steps. The skill's example output shows the sample size results like this:

```
📊 Sample Size Calculation:
  • Primary Endpoint: [Endpoint name]
  • Sample Size Per Arm: [n_per_arm]
  • Total Enrollment Target: [adjusted_n_total]
  • Power: [power]%, Alpha: [alpha]
```